**`HANDLERS`: host-side `pymongo` for a Claude Managed Agents agent**

`HANDLERS` is the Python dict that maps each data tool to its function in the Claude Cookbook's MongoDB Atlas fraud-review agent on Claude Managed Agents. The functions are host-side, meaning they execute `pymongo` in the application's own process rather than in the agent's sandbox. The MongoDB credential never leaves that process. Two of the five entries appear below, where `coll` is the transactions collection and the `tool_` functions are the example's helpers.

```python
HANDLERS = {
    "get_transaction": lambda inp: tool_get_transaction(coll, inp["transaction_id"]),
    "detect_fraud_ring": lambda inp: tool_detect_fraud_ring(coll, inp["account_id"]),
}
```